**Asking for a cheap, fast or capable model in MCP sampling**

Low cost, low latency and advanced capability are the three needs that a Model Context Protocol (MCP) server can weigh when it requests a completion from the client's LLM through sampling. The server rates each need on a scale from 0 to 1, and a larger number means the need matters more. The wish for cheaper models goes in `costPriority`, the wish for faster ones in `speedPriority`, and the wish for more capable ones in `intelligencePriority`. New implementations SHOULD NOT adopt sampling, which protocol version `2026-07-28` deprecates.